**Q: If I give Claude Design no style direction at all, it falls back on a look it already likes, right?**

Yes, according to Anthropic product designer Nate Parrott. Writing on July 24, 2026 about Claude Design, Anthropic's beta tool for making visual work with Claude, he said that when left undirected, Claude picks one of its favorite aesthetics, and that you would probably recognize them. He offers three ways to head this off. You can specify fonts and colors yourself. You can provide a moodboard, meaning a set of images for inspiration. Or you can ask Claude to brainstorm font-and-color pairings and go back and forth until one pairing feels right.